To avoid keeping an idle poller running for self-hosted sandboxes in Claude Managed Agents (beta), you can begin polling only when an event arrives. This takes an endpoint reachable by Anthropic and a handler that reacts to `session.status_run_started`. Once woken by that event, the handler polls the queue. The pattern's name is webhook-triggered, as opposed to always-on.